# Review comments on a runbook for the HIPAA configuration and Cowork

An administrator at a Claude Enterprise organization drafted these runbook lines for Cowork (local mode), which is Cowork running locally in Claude Desktop. The reviewer's comments follow each line.

> "Run the verification on every laptop before the change."

The timing is backwards. The check comes after the Primary Owner applies the HIPAA configuration, and it's run on one managed computer. It has four parts: Cowork is on, Claude Desktop is restarted, the account menu shows its label, and monitoring events are inspected.

> "Confirm that the collector receives events."

Receiving events isn't the test. Since we use Cowork monitoring, run a Cowork task and confirm that prompt text, model responses, and tool inputs are all absent from the events.

> "The HIPAA configured label proves we're on the unified configuration."

It doesn't, because the earlier (local mode) configuration shows the same label. An Owner should look for a checked **Unified HIPAA configuration** row under **Organization settings > Data and privacy** (claude.ai/admin-settings/data-privacy-controls).

> "No row means we're on the earlier configuration."

An organization can be on the unified configuration with no row visible. Ask the Anthropic account team, or Anthropic Support if there is no account team.

> "Turn on Chat and Cowork unified and accept the list as shown."

The list that opens selects the custom roles that can have **Chat and Cowork unified**. The Owner has to clear the roles of members who should stay on Cowork (local mode) before confirming.